**An agent name that gets rejected**

Siobhan organizes her custom Claude Code agents by team and chose names such as `payments:reviewer` and `search:tester`. After an update in July 2026, those names were refused, although she had edited nothing in the files.

The colon was the problem. Claude Code 2.1.218 (July 22, 2026) changed agent markdown files, the files in which such agents are defined, to reject agent names containing `:`. The character is reserved for plugin namespacing, so it is not available as a personal grouping mark in an agent's name.

Siobhan has to rename each affected agent so that no colon remains. She can still signal the team with a different spelling, for example `payments-reviewer` in place of `payments:reviewer`.